Having chatted on claude.ai for long stretches, the builder of a travel itinerary bot expected old messages to drop away by themselves in the Claude API as well. In one very long planning session, a reply was cut short.

Chat interfaces such as claude.ai can manage the context window, the text the model can reference while responding, on a rolling "first in, first out" basis. Standard Claude API requests accumulate tokens progressively. Each turn's input contains all previous conversation history, preserved completely, plus the current user message. The response then becomes part of the next turn's input. By turn 3, the input holds three user messages and two earlier responses. This growth continues until the context window limit cuts off the output. For long-running conversations, server-side compaction is the primary way to manage it.